**`404` from the Artifact version download**

A `404` from the Claude Compliance API's `GET /v1/compliance/apps/code/artifacts/{artifact_id}/versions/{version_id}` has several possible meanings. The Artifact doesn't exist, the API key cannot read it, or the version is no longer kept. Older versions are dropped as new ones are published, so the response to a missing version is to list the Artifact's versions again. The same status is returned when the organization's customer-managed encryption key can't be used; retry once the key can be used again.